When a Claude API request reads a prompt prefix out of the prompt cache, the read refreshes that prefix as well, and Anthropic's pricing lists both effects under a single rate called "Cache hits and refreshes." Putting a prefix into the cache is billed separately, according to which cache receives it. Storing it in the 5-minute cache falls under "5m cache writes," while storing it in the 1-hour cache falls under "1h cache writes."